Retained data enters a customer-held Enterprise Frontier Safeguards (EFS) S3 bucket through an IAM role that can write objects but has no grant to fetch or delete them. Its S3 permissions are `s3:PutObject`, `s3:AbortMultipartUpload` and `s3:ListMultipartUploadParts`, scoped to `slab/` and `media/` and the same folders under `safeguards-data/`. On the key that encrypts the bucket it may call `kms:GenerateDataKey` and `kms:Decrypt`. Anthropic's CloudFormation template names it `anthropic-efs-${RoleDigest}-ingest`, with RoleDigest being the 20 characters that make the stack's role names its own.